When no playbook is configured, the vendor-agreement-review skill in Anthropic's commercial-legal plugin has no team positions to match a contract against. In that provisional mode it tells Claude to flag common vendor-contract risks from first principles. The skill names four examples: unlimited liability, no data-breach carveout, uncapped indemnity and auto-renewal without notice. Its list ends in "etc.", so these four are illustrations and other common risks can be flagged too.